**No nesting, five at a time, $5 total: a Claude Agent SDK recipe**

A repository-wide audit can be held to one layer of subagents (agent instances spawned for subtasks), five running simultaneously, and an estimated $5 of spend. The first two bounds are string values in `env`, and the third is a numeric query option, `max_budget_usd` or `maxBudgetUsd`. TypeScript spreads `process.env` because its `env` replaces the subprocess environment. Releases older than TypeScript SDK v0.3.219 or Python SDK v0.2.127 should be upgraded first.

```typescript
options: {
  env: { ...process.env, CLAUDE_CODE_MAX_SUBAGENT_SPAWN_DEPTH: "1", CLAUDE_CODE_MAX_CONCURRENT_SUBAGENTS: "5" },
  maxBudgetUsd: 5,
},
```

```python
options=ClaudeAgentOptions(
    env={"CLAUDE_CODE_MAX_SUBAGENT_SPAWN_DEPTH": "1", "CLAUDE_CODE_MAX_CONCURRENT_SUBAGENTS": "5"},
    max_budget_usd=5.0,
)
```